A bike-shop repair assistant on `claude-opus-5-5` sometimes gets refused just after emitting a tool call, with half an explanation on screen. To let `claude-opus-4-8` finish it, the developer uses fallback credit (beta, Messages API) and a small cleanup function in the Python SDK:

```python
def send(model, messages, token=None):
    return client.beta.messages.create(
        model=model,
        max_tokens=1024,
        cache_control={"type": "ephemeral"},
        messages=messages,
        fallback_credit_token=token or anthropic.omit,
        betas=["fallback-credit-2026-07-01"],
    )


def continuation(content):
    blocks = [block for block in content if block.type != "tool_use"]
    if blocks and blocks[-1].type == "text":
        blocks[-1] = blocks[-1].model_copy(update={"text": blocks[-1].text.rstrip()})
    return {"role": "assistant", "content": blocks}


response = send("claude-opus-5-5", messages)
details = response.stop_details
if details and details.type == "refusal":
    token = details.fallback_credit_token
    if details.fallback_has_prefill_claim:
        messages = [*messages, continuation(response.content)]
    response = send("claude-opus-4-8", messages, token)
```

`continuation` removes `tool_use` blocks first, then swaps a final `text` block for a copy with trailing whitespace stripped, and wraps the result as an assistant message. It is appended only when `fallback_has_prefill_claim` is true. The retry with the token happens either way, within 5 minutes.